A theatre chain updates seat maps across dozens of venues, and each publish step asks a box-office manager for approval. When a manager interrupts the job, the app wipes its approval queue, on the theory that those requests are void. Afterwards the session refuses new instructions.

The requests came from threads of a dynamic workflow run, a multi-phase job on Claude Managed Agents (beta). A `user.interrupt` doesn't necessarily clear them: a run thread's tool call might still be waiting on the client, and each one needs an answer. While the session is `idle` with `requires_action`, a `user.message` returns 400, although with async tools it is usually accepted.

The queue should survive the interrupt. For every publish step the manager no longer wants, the app denies the confirmation, which is how a call that asks for confirmation is cancelled. The next message follows once all calls are answered.